A retired engineer asked Apple to refund the Claude subscription he bought on his iPhone and assumed the matter was closed. His daughter, checking his bills, asks whether he'll be charged again next period. Unless he takes one more step, he can be.

For a subscription purchased on Claude for iOS, requesting a refund from Apple doesn't cancel the subscription. The refund request and the cancellation are separate actions. The request, filed at reportaproblem.apple.com, asks Apple to review the payment, and Apple decides at its discretion. Avoiding future charges requires cancelling the subscription too. The Claude Help Center article "Cancel your Pro, Max, or Ultra subscription" has the cancellation instructions he needs.